**I published a fix to my site two minutes ago and asked Claude Code to re-check the page. It described the old text. I assumed every fetch was live?**

Not every fetch is live. Claude Code's WebFetch tool holds on to its copy of a page and reuses it for 15 minutes. A repeat request inside that window can be answered from the saved copy, which is why Claude described the page as it stood before your edit.

You can wait until the 15 minutes have passed and ask again. To make the reuse period shorter or longer, set `CLAUDE_CODE_WEBFETCH_CACHE_TTL_MS`, which controls how long WebFetch keeps using its copy.